**Public addresses and Claude Code's `/login`**

A gateway whose hostname resolves to a public address cannot serve Claude Code clients, because `/login` accepts gateway hosts only on private addresses and refuses the rest. That restriction shapes the example deployment on Google Cloud. Since public exposure would leave clients unable to use the gateway, public ingress is left out of the choices in the Claude Gateway Terraform module for Cloud Run, found at `examples/gateway/gcp/terraform` in anthropics/claude-code.